An HR vice president has budget for an onboarding agent and needs to know whom to line up before work starts. The "people" item in the readiness checkpoint of Anthropic's forward deployed engineering (FDE) playbook lists them. According to "How Anthropic's engineers turn ideas into AI agents" (December 7, 2026), a build needs a business DRI, the person with the authority to settle disputed cases, and subject matter experts (SMEs) with dedicated weekly time for review. It also needs an engineer who can build and deploy the connectors, an executive sponsor who can unblock, and teams that are ready to adopt the new ways of working. The team gives its reason for the last requirement: even a strong agent will have little impact if the organization is not ready to change its ways of working.